A role on a Claude project can be assigned to a whole RBAC (role-based access control) group. The Claude Compliance API's List project collaborators endpoint reports that assignment as an entry in its `data` array, with the granted role and the time of the grant. The entry is recognizable by a `type` of `"group"`, and the tagged ID of the group that received access is found in `group_id`.